Twelve is the number of integrated tools that Claude Code users get from one plugin for working with code across their repositories. Taken together, the twelve cover search, code navigation and analysis, and the marketplace listing ties them to tasks such as exploring unfamiliar codebases and tracing how symbols are used across repositories. The plugin with this toolset is Sourcegraph, which reaches a Sourcegraph instance via MCP.